**An empty or unfamiliar Auto mode test result**

Some tests of the provider's Auto mode review through a Claude Desktop gateway end without a usable answer. An unlisted line, or fixes that change nothing, should go to your Anthropic representative along with the diagnostic report. A report that is silent about the review has its own steps: verify first that **Auto** was the session's permission mode, and update Claude Desktop next. Silent here means that `cli-diagnostics-log.txt` has no entry from the test with the `event` value `cli_api_auto_mode_server_check`.